Notion and Atlassian (Confluence) are the two MCP servers that come included when the Operations plugin needs a knowledge base. Guru and Coda serve the same role but are named only as other options. The plugin, which Anthropic publishes in the knowledge-work-plugins repository, groups these four products in a single connector category and writes it in its files as `~~knowledge base`.